Two details are useful when tracing a failed Microsoft Entra ID sign-in through the OS identity broker in Claude Desktop on 3P: the time of the attempt and the error that came back. The broker, the operating system's built-in Microsoft sign-in component, has its own diagnostics outside the app (Event Viewer on Windows, the unified log on macOS). The record of when Claude Desktop attempted the brokered sign-in and which error was returned is kept in a separate place, the Claude Desktop app's own log.